**Metaview plugin: tool count**

The Metaview plugin for Claude lists 16 tools on its Claude marketplace page. Five of them are:

```
get_user_context
search_conversations
group_conversations
get_chart_data
get_enrichment_status
```

Two of these five have `conversations` in their names, and three begin with `get_`. The remaining 11 tools on the list have names that refer to fields, reports, sequences and send-on-behalf permissions.